**Q: Our toolchain lags behind the latest Rust compiler. How much warning do we get before Anthropic's Rust SDK starts requiring a newer one?**

The `anthropic` crate has a stated policy for its minimum Rust version. An increase happens only in a minor release, the newly required compiler is at least six months old, and the changelog announces the change three months in advance.

Two exceptions apply. A security fix may shorten both the six-month and the three-month period, and pre-releases are exempt from the policy. The second one matters today, since the SDK is in public beta and is described as pre-release software.